**Claude drafted five benchmark items for my research. Do I just accept them?**

Give feedback first. Claude Academy's beta course "AI Fluency for Scientists" suggests imagining that someone you work with had proposed these items, and reviewing them in that spirit. Ask yourself three questions. Which items don't matter to your work? Which ones are too easy? And where is "what good looks like," the description of a passing answer attached to each item, wrong? Tell Claude your answers and look at what it changes. This review comes before you save the benchmark as a skill for repeated use.